`<system-note>` and its companion `<session-context nonce="...">` serve different purposes. The first holds a note for Claude, for example how to handle the message or what changed in the session. The second holds instructions and context for the session, for example a project's instructions and memory. Both are XML-style tags around some of the text that Anthropic adds, and they appear inside `text` blocks of Claude Tag and new projects experience transcripts that the Compliance API returns to Claude Enterprise organizations.